**Q: My understanding is that Anthropic's inventory-planner skill picks whichever sales window fits a product best, either last week or last month. Is that right?**

No. The inventory-planner skill, part of Anthropic's small-business plugin in the GitHub repository anthropics/knowledge-work-plugins, tells Claude to calculate both rates for every item, always. Velocity here means units sold per day:

- **7-day velocity** = units sold in the last 7 days ÷ 7
- **28-day velocity** = units sold in the last 28 days ÷ 28

The aim is not to choose a winner between them. The skill wants both numbers because the gap between the 7-day rate and the 28-day rate is itself informative about what is happening to the item.